**We thought each workspace owned its own CMEK key config in the Claude API, so we planned to change the provider details later when we reorganize. Will that work?**

Two parts of that plan need adjusting. First, CMEK external key configs (`ExternalKey` objects) are organization-scoped: the config belongs to the organization, and workspaces attach to it. Second, once any workspace references a config, its provider fields become effectively immutable. Data that has already been encrypted needs that config in order to be decrypted, which is why those fields stay fixed.

In practice, get the provider details right before the first workspace attaches. You can review a config with `GET /v1/organizations/external_keys/{external_key_id}`.